**Success Responses (plugin-dev, mcp-integration)**

"Success Responses" is the part of the mcp-integration tool-usage guide, in Anthropic's plugin-dev toolkit for Claude Code, that covers what a plugin command should do after a Model Context Protocol (MCP) tool call works. The guide lists four actions: pulling out the relevant data, formatting it, confirming the result, and adding links or IDs.

```markdown
Steps:
1. Call MCP tool
2. On success:
   - Extract relevant data from response
   - Format for user display
   - Provide confirmation message
   - Include relevant links or IDs
```